# Worked example: cleaning a build folder on a USB drive with Claude Code

A developer on macOS starts Claude Code in `/Volumes/USB`, uses Manual mode, and has the allow rule `Bash(rm *)`. Claude proposes:

```bash
rm -rf build
```

**Step 1: resolve the target.** A relative target counts from the working directory, so this command points at `/Volumes/USB/build`.

**Step 2: compare it with the mounted drive shapes.** Each placeholder is exactly one path segment. Under `/Volumes`, the listed shapes are `/Volumes/<drive>` and `/Volumes/<drive>/<name>`, and the target fits the second. Under `/System/Volumes`, the list has `/System/Volumes`, `/System/Volumes/<volume>`, and `/System/Volumes/<volume>/<name>`. Under `/mnt`, it has `/mnt/<name>`, plus `/mnt/<letter>/<name>` for a one-letter mount such as WSL's `/mnt/c`.

**Step 3: read the prompt.** The mounted drive prompt appears on macOS, Linux, and WSL when a recursive `rm` hits a listed path. Its reason has the form `Dangerous rm operation on mounted drive path: <path>`. Dropping the recursive flag and writing `rm /Volumes/USB/build/*` would not avoid it, since Claude Code reads a `/*` target as a removal of `/Volumes/USB/build`.

**Step 4: decide.** The allow rule doesn't help. Claude Code handles the command as a critical-path removal, the treatment it gives protected directories like your home directory, and that means a prompt or a denial depending on the permission mode. Manual mode asks, so the developer can approve and let the `rm` run.

The other option is to turn the prompt off before launching:

```bash
export CLAUDE_CODE_DISABLE_MOUNTED_DRIVE_RM_PROMPT=1
claude
```

In that session, with the same rule, mode, and directory, `rm -rf build` runs with no prompt.